**Tool reference**

Tool reference is Anthropic's complete list of the tools that it provides for use with Claude. Code execution, web search and computer use are three of those tools, but they are not the whole set, and Tool reference lists all of them. A developer building an agent that uses tools with the Messages API can consult it to learn which other Anthropic-provided tools exist beyond those three.